Claude Science, Anthropic's product for scientific research, was in beta as of December 15, 2026, the date Anthropic announced its move from a standalone app into Claude on web and desktop. At that time it was included in paid Claude plans, and Anthropic said there was no change to pricing.